**Decision guide: `ClaudeSDKClient` or `query()` for a pipeline stage**

The Python Claude Agent SDK offers both `ClaudeSDKClient` and `query()`. The vulnerability detection agent in the April 2026 Claude Cookbook uses each for a different part of one pipeline.

| Stage | Entry point | Output |
|---|---|---|
| Threat model | one multi-turn `ClaudeSDKClient` session | `THREAT_MODEL.md` |
| Find, triage, report | separate chained `query()` calls | schema-conformant JSON |

**Pick a client session when a later turn needs an earlier turn's tool results.** The threat model is such a case. In the first turn, called bootstrap, Claude uses `Read` on the code and drafts context, assets, entry points and trust boundaries, threats and open questions. In the second turn, the interview, the application owner's answers arrive, and Claude adjusts likelihood and impact before writing the file beside the target. Sharing a session makes the bootstrap's tool results visible to the interview, with no need to re-send the code. Here `TARGET_DIR` is the directory being assessed and `ENGAGEMENT_CONTEXT` is a text block stating the assessment's scope:

```python
tm_options = ClaudeAgentOptions(
    model="claude-opus-4-7",
    cwd=str(TARGET_DIR),
    system_prompt={"type": "preset", "preset": "claude_code", "append": ENGAGEMENT_CONTEXT},
    allowed_tools=["Read", "Write", "Edit"],
    disallowed_tools=["Bash"],
    permission_mode="acceptEdits",
)
async with ClaudeSDKClient(options=tm_options) as tm_agent:
    ...
```

**Pick `query()` for stages that are chained as separate calls.** The agent runs find, triage and report this way.

**Stream handling does not affect the choice.** `query()` returns an `AsyncIterator[Message]` that ends after a `ResultMessage`, and so does `ClaudeSDKClient.receive_response()`. One helper built on `async for msg in stream` consumes the output of either.